Shoppers ask a camping-gear advisor to compare tents. To answer, it fetches manufacturer pages padded with boilerplate, views huge photos that users upload, and pulls full stock listings from several stores when only the matching items matter.

Each kind of bulk has its own input-trimming lever on the Claude API. Dynamic filtering in the web fetch tool keeps boilerplate out of fetched pages. Image resizing right-sizes vision inputs such as the photos. Programmatic tool calling handles the listings: Claude runs several tool calls from code, and only the filtered result enters the context. The documentation for programmatic tool calling reports 24% fewer input tokens on agentic search benchmarks, along with a higher score.

These levers interact with the prompt cache and with each other, so the developer checks net cost and uses cache diagnostics after enabling each one.